**Planning an internal admin tool, and I'd prefer to write it in Rust. Will I have to switch languages to reach Anthropic's Admin API?**

No, you can stay in Rust. The Anthropic Rust SDK supports the Admin API through a Cargo feature, meaning an optional part of the crate that you enable by name. The feature is called `admin`, and this command turns it on:

```bash
cargo add anthropic --features admin
```

The SDK is async and needs Rust 1.94.1 or later. Its standard installation also adds the Tokio runtime with `cargo add tokio --features macros,rt-multi-thread`. For a tool that you expect to maintain, remember that the SDK is in beta, and a minor release before version 1.0 can include breaking changes.